`builtinBrowserDefaultDomainPolicy` defaults to `"allow"` in third-party (3P) Claude Desktop deployments, and v2.9939.2 (2026-09-24) changed how the built-in browser behaves under that default. Claude began asking before each of its actions on a site that Anthropic's site-safety list flags for confirmation. The confirmation is skipped only for a site listed in `builtinBrowserAllowedDomains`, a setting that applies under the `"block"` policy. Sites that the site-safety list blocks stay blocked under either policy.